**Q: I deployed an MCP allowlist for Claude Code, and a developer simply added his own entry in his home directory and got his server running. How do I lock it down?**

Set `allowManagedMcpServersOnly: true` together with `allowedMcpServers` in a managed settings source. That pairing makes the allowlist authoritative. While `allowManagedMcpServersOnly` is off, you have a soft allowlist, which users can broaden from any settings file, including `~/.claude/settings.json`.

```json
{
  "allowedMcpServers": [
    { "serverUrl": "https://mcp.example.com/*" }
  ],
  "allowManagedMcpServersOnly": true
}
```

With both keys in managed settings, users can add the approved servers they want and other servers are blocked, apart from those that skip the allowlist check, such as servers provided through `managedMcpServers`.